**Q: What's Clio? I saw the name in connection with Claude and privacy.**

Clio analyzes usage patterns, and it does so while protecting user data. Anthropic explains how in an article called "How does Clio analyze usage patterns while protecting user data?". You can find it at privacy.claude.com, the Anthropic Privacy Center, in the Consumers collection that covers the Claude Free, Pro and Max plans. If your interest goes beyond Clio to data protection generally, that collection carries another article, "How does Anthropic protect the personal data of Claude users?".